Word, PDF, Markdown, and Google Docs are the formats available for saving a document out of a personal Claude account ahead of a move into a Team or Enterprise workspace. Doing that export in advance matters, since the migration does not transfer Claude Docs, and it leaves Claude Sheets behind as well. Once the move finishes and the personal account closes, there's no further chance to export them.